**`skills_over_mcp_enabled`**

`skills_over_mcp_enabled` marks a change to the Skills over MCP setting, which lets an organization's members use the skills that connectors serve. It is one of the update types in a `ClaudeOrganizationSettingsUpdated` activity, which you retrieve from Anthropic's Compliance API with `GET /v1/compliance/activities`. The `current_value` and `previous_value` fields are both optional and hold a boolean or null.

```json
{
  "type": "skills_over_mcp_enabled",
  "current_value": true,
  "previous_value": false
}
```